Tomás maintains a build pipeline and listed `CronCreate` as the one tool for his Claude Code helper. The tool name is spelled correctly, yet the helper is refused with "Agent would be spawned with zero tools" and the entry is reported as not available to subagents.

Claude Code subagents run in the background by default, and background subagents keep a smaller set of built-in tools that drops some, including `CronCreate`. Tomás has two choices. If the subagent doesn't need that tool, he removes the entry from its `tools` list. If it does, he lets Claude wait for the subagent, because a subagent Claude waits for runs in the foreground and keeps the tool. His definition contains `background: true`, so he must remove that field first: it holds the subagent in the background.